Claude Opus 5.6 is a Covered Model, a class of models on Claude Platform that require 30-day data retention, and it keeps that requirement when it serves as the advisor in the beta advisor tool. The advisor is the model that the executor, the model doing the task, consults for guidance. An organization that qualifies to use Covered Models with zero data retention is exempt. Otherwise the organization or workspace has to meet the 30-day requirement, and the request fails if it does not.